**Who turns on Claude Code Review for a repository?**

*I have write access to our GitHub repo. Can I enable Claude Code Review myself and make it run on every push?*

Setup belongs to Owners and Claude Ship admins. Claude Code Review is a managed service that your Claude organization turns on for a set of GitHub repositories. An Owner or Claude Ship admin turns it on, then chooses for each repository when reviews run (**Once after PR creation**, **After every push**, or **Manual**) and at what level, meaning how thorough they are. Once it's on, your write access lets you request reviews with `@claude review`. If your plan doesn't include Code Review, you can review your branch from a Claude Code session with `/code-review`.